**My impression is that Rocket Money's AI engineering lead sees AI's value mainly in small everyday mental chores. Is that right?**

That matches what he said. Chase Adams, VP of AI Engineering at Rocket Money, told Anthropic in a Q&A that the best use of AI is "carving out the small things you carry in your head and shouldn't have to." As an example, he said he doesn't want to remember that three birthdays land in one month and that his budget should flex for it. According to Adams, people handle such things in their heads, do them badly and get stressed by them. He said Rowan, Rocket Money's text-message financial assistant built on Claude, can take them off users' plates.